Admins who want their endpoint detection and response (EDR) sensor running in the place where Claude Cowork executes code got that option in beta on November 2, 2026. That place is a virtual machine on the user's computer. Anthropic announced the capability that day under the title "Claude Cowork now supports EDR sensors."